**A banner names a host and nothing loads**

On Monday morning, Claire, a paralegal, opens Claude Desktop on 3P (third-party inference) and sees a "Can't reach" banner with a server name in it. Her office sends web traffic through a proxy.

The banner means that the app could not get a response from the host it names. Behind a proxy there are three usual causes: the proxy resolved for that host is unreachable, it requires a sign-in that the app cannot perform, or it does not allow the host.

Claire clicks **Copy report for IT** on the banner to capture the details and sends them to her administrator. The administrator confirms two things. First, the device's OS proxy settings, or the pinned key if a proxy is fixed through managed configuration, point at a reachable HTTP proxy. Second, the proxy allows the inference host, where model requests go.